Priya started a refactoring task on claude.ai during her train ride, and now that she is at her desk she wants to keep going in her editor without retyping the whole history. The Claude Code VS Code extension can resume a cloud session, meaning a session started on claude.ai, as long as she signed in to the extension with a claude.ai subscription.

She opens **Session history** at the top of the chat panel, or the sessions list from the Claude icon in the Activity Bar. There she clicks the **Cloud** tab and selects the session. On versions before v2.1.333 the same tab is labeled **Web**.

Resuming downloads a copy of the conversation history to her computer. Whatever she does afterward in VS Code stays local, because changes don't sync back to claude.ai.